# Git worktrees and permission rules in Claude Code 2.1.361

A git worktree is a second checkout of the same repository, and Claude Code can work inside one. It does so through the `EnterWorktree` and `ExitWorktree` tools, or from the start of a session with the `--worktree` option. Version 2.1.361, released on January 6, 2027, changed how permission rules follow Claude into these checkouts.

On entry, `EnterWorktree` began applying the `permissions.deny` rules that the worktree holds, and naming every one of them except the edit rules. Windows has a side effect: a Bash deny rule in the worktree turns PowerShell off.

Sessions started with `--worktree` were changed to keep rules from a `.claude/settings.json` that is git-ignored or untracked. They keep its `permissions.deny` rules and most, though not all, of its `permissions.ask` rules. Resumed sessions got a similar change, keeping the deny and ask rules that had been set for that one session alone.

Confinement became a matter of two rules. Denying `ExitWorktree` by itself stopped holding Claude within `.claude/worktrees/`, with Claude Desktop as the exception. Elsewhere, `EnterWorktree` has to be denied as well.

The release also guarded what leaves a checkout. When the user's git setting `push.default` is `upstream`, Claude's `git push` was changed to use `push.default=simple`, so that a branch tracking `main` does not get pushed to `main` by accident. A user who does want `main` updated asks Claude for it by name.